Anthropic's guide "The AI investment firm" says that handoffs between people become simpler when a firm works with AI agents. The reason it gives is that an agent can take a task through several steps. The claim covers handoffs within a single team as well as handoffs between teams, and it appears under the practice "redesign roles for human-agent work."